If you place your own proxy or gateway between a self-hosted Claude Managed Agents server and the model, and all model calls then fail, check whether it rejects a field in the request body. On the calls that carry that field, acceptance is required. Be aware too that the field can reach another provider when a model gateway or proxy passes the call along. The field to allow is `metadata.user_id`.